**Where's the delist button for a connector?**

*We're shutting down the service behind our connector. A colleague removed her plugin from the Claude directory with a click in the developer portal, so I've been hunting for the same option on our connector. What am I missing?*

Connectors and plugins follow different routes. To remove a connector from the Claude directory, send an email to `mcp-review@anthropic.com`. What your colleague used is the plugin process: she opened her plugin in the developer portal and selected **Delist plugin** from the plugin's menu or its **Settings** tab. That self-service route applies to plugin listings, while connector removal is handled by email.